**Q: Any prerequisite before kicking off a certificate option change? Claude Enterprise MCP tunnel. A teammate began replacing our certificate authority last week and never closed it out.**

That open work is the prerequisite. A certificate authority (CA) replacement has to be finished before you start changing the certificate option of a Claude Enterprise MCP tunnel, so the two jobs run one after the other and never overlap. Have your teammate complete the CA replacement, or complete it yourself. After that, begin the option change, which replaces the running install with a second install that uses the new option. Its first step is making sure that all installs together stay within three tunnel clients, counting both pods and hosts.